**Q: For keys in our default Workspace, I expected the workspace ID to be empty or some placeholder. Do I need to special-case that?**

You don't. In the Claude API, the `scope` field of an `APIKey` object says where the key belongs. When a key belongs to one Workspace, `scope` has `type` set to `"workspace"` and a `workspace_id`:

```json
"scope": {
  "type": "workspace",
  "workspace_id": "wrkspc_01AbCdEfGhJkLmNpQrStUvWx"
}
```

That `workspace_id` is the Workspace's real ID, and this holds even when the Workspace is your organization's default one. Code that groups keys by `workspace_id` can treat default-Workspace keys like keys in any other Workspace.